Three weeks into a pilot at a university's administrative offices, Yuki has a gut feeling that some departments tried Claude's delegation tool once and drifted away. She wants a scorecard that separates trying it from relying on it.

A Claude Cowork rollout has two sets of metrics for this. To measure whether people are using it:

- activation rate (logged in / licensed)
- weekly actives by cohort
- return rate (week-2 retention)
- days from training to first real task

To measure how deeply they use it:

- sessions per active user
- advanced-feature uptake (connectors, skills, plugins)
- champion-to-user touchpoints, where champions are enthusiastic adopters who drive peer adoption
- help-session participation

Yuki treats each department as a cohort. Admissions shows a high activation rate with a low return rate, which confirms her hunch, and she reviews both lists weekly to see whether the numbers improve.